For a tram arrival-times app, the lead coding agent has a reviewer, a test writer and permission to copy itself. When a change is large, the developer wants one thing spread across many files: review. Copying the same helper list into every part of the configuration would not express that.

Claude Managed Agents (beta) keeps separate lists for threads (`subagents`) and for workflow runs (`workflows`), which handle work with many pieces. In the Python SDK, the lead's `multiagent` argument can read:

```python
multiagent={"type": "multiagent_20261001",
            "subagents": {"type": "enabled",
                          "predefined_agents": [reviewer.id, test_writer.id, {"type": "self"}],
                          "inline_agents": {"type": "disabled"}},
            "workflows": {"type": "enabled",
                          "predefined_agents": [reviewer.id],
                          "inline_agents": {"type": "disabled"}}}
```

All three entries are available as threads, where `{"type": "self"}` means a copy of the lead. Only the reviewer is listed for workflows. That matches a `system` prompt whose one use of a workflow run is giving each changed file to a reviewer.